A Claude Enterprise user who picked Opus for a complex coding job may find it still selected when starting a routine task, for which Anthropic suggests Sonnet. This happens because the model selector keeps the last choice, which is why users should look at it before they start. Although the org defines a default model for new conversations, users remain free to choose another, and the start of a task is the time to do so. The admin setting that stops the last choice from carrying over is Always start with the default model.